The legal-clinic `status` skill in Anthropic's claude-for-legal repository can produce a court-ready status report through `/legal-clinic:status court`, yet it states that it does not file anything with a court. Its part ends at drafting the document. The supervising professor reviews the draft, and filing then happens according to the law school clinic's own procedure.